**Our gateway's model accepts fewer output tokens than Claude Code asks for. I heard the automatic retry for `max_tokens` errors was removed for good. True?**

It was removed, but only for one release. Claude Code 2.1.326 had brought an automatic retry at the limit named in a `max_tokens` error. Version 2.1.329 removed that retry and advised anyone behind a gateway whose model takes fewer output tokens to set `CLAUDE_CODE_MAX_OUTPUT_TOKENS` to that limit. Version 2.1.330 then reverted the removal, restoring the automatic retry when `max_tokens` exceeds a model's or gateway's limit. The environment variable advice was therefore tied to 2.1.329, the version without the retry.